# Onboarding memo: why our coding agent still saves its own transcript

Welcome to the team. You will notice that our agent uses message threads on the Claude Messages API and also writes each message to its own store. New engineers often ask whether the store is redundant, so here is the reasoning.

Our agent runs long tool loops. Without a thread, each pass through the loop would have the whole conversation uploaded, validated and tokenized again. Message threads, currently in beta, remove that repetition: the API holds the conversation for a short time and we send only the newest messages.

That server-side copy is a convenience we cannot inspect. The API offers no call to list threads, read one back or delete one. If you search for thread endpoints and find some under Claude Managed Agents, those belong to session threads, a separate feature that shares only the name.

We also cannot tell from a response whether the turn was saved. The API does not store a turn that a fallback model wrote, for example, or one whose closing tool call was cut off by `max_tokens`. We learn of the gap when the next request returns a 404 with `thread_not_found`. At that point our transcript, with Claude's replies in it, is what we resend in full to start a new thread. We call this the replay path, and any new threaded code needs one from the first commit.

One deployment rule follows from how threads are scoped. A request from an organization, workspace, user or service account other than the one that created the thread is a cause of `thread_not_found`. Route every turn of a conversation through the same API key and workspace. On Claude Platform on AWS, use the same IAM role or user as well.